Two requests reach Tomás, the Claude Enterprise administrator at a logistics company, on the same morning. His manager wants to know whether the seats they bought are being used. A fellow administrator wants to know about a change someone made to the organization's settings last week.

These questions go to two different Claude Enterprise tools. The usage analytics dashboard answers the manager, because it tracks adoption, usage patterns, and seat utilization, that is, how much the purchased seats are used. Audit logs answer the colleague, because they track user activity, conversation events, and admin changes.

Tomás opens usage analytics when the question is how widely and in what patterns Claude is being used. He turns to the audit logs when the question concerns events, such as what a user did or what an administrator altered.